The rebroadcast of "Claude in Microsoft Foundry: Tool Integrations in Practice" was a pre-recorded event. It replayed a session originally held on 3 September about tool integrations for Claude in Microsoft Foundry hosted on Azure. Although the presentation itself was a recording, the event listing stated that Anthropic team members would be in the chat live to answer attendees' questions.